An operations manager at a logistics company is building a cash-flow sheet and needs to know when the Claude Team plan payment leaves the card. He assumed it would work like a utility bill, arriving after the period ends and reflecting how many people were on the account by then.

The Team plan works the other way around. The payment method on file is charged at the beginning of the billing cycle, and the amount is based on the number of seats on the plan at the beginning of that cycle.

For his forecast, he places the charge at the start of each cycle and uses the seat count on that date. He should also leave room for mid-cycle charges: adding members or upgrading seats during the cycle is billed immediately at a prorated amount.